In an Agent Skill on Claude Platform, the main body of `SKILL.md` carries procedural knowledge: workflows, best practices and guidance. An Agent Skill is a directory that gives Claude domain-specific expertise, and this body is where the author explains how the work is done. A PDF-processing Skill can use a "Quick start" heading with a Python example built on pdfplumber:

````markdown
# PDF Processing

## Quick start

Use pdfplumber to extract text from PDFs:

```python
import pdfplumber

with pdfplumber.open("document.pdf") as pdf:
    text = pdf.pages[0].extract_text()
```
````